**Java SDK, `claude-fable-5-2`: which builder calls turn on server-side refusal fallbacks, and can I pick the fallback model?**

Server-side refusal fallbacks are a beta, opt-in Claude API feature; without them a refused request just stops. Work on the beta `MessageCreateParams.builder()` from `com.anthropic.models.beta.messages`, and add two calls:

```java
.fallbacksDefault()
.addBeta(AnthropicBeta.SERVER_SIDE_FALLBACK_2026_07_01)
```

Choosing the models is possible too. To name them yourself, pass a list of `BetaFallbackParam` objects to `.fallbacksOfFallbackParams(...)`:

```java
.fallbacksOfFallbackParams(List.of(
    BetaFallbackParam.builder().model(Model.CLAUDE_OPUS_4_8).build()))
.addBeta(AnthropicBeta.SERVER_SIDE_FALLBACK_2026_07_01)
```

The `AnthropicBeta` constant lives in `com.anthropic.models.beta` and corresponds to the `server-side-fallback-2026-07-01` beta header, which the `fallbacks` parameter uses.